A team lead messages Marcus, the platform administrator at a logistics company, with a question: which roles in their Anthropic organization go with one particular integration? Marcus has the integration's ID but no quick way to answer, and he would like to do it from a Python shell.

In the Anthropic Python SDK, the beta organization API has a sub-resource for this under connectors. `client.beta.organization.connectors.rbac_roles.list(connector_id, **params)` lists the RBAC (role-based access control) roles for one connector. The connector's ID is the first argument. The method sends GET /v1/organizations/connectors/{connector_id}/rbac_roles and returns a `SyncPageCursor[BetaConnectorRBACRole]`, a page whose items are `BetaConnectorRBACRole` objects.

```python
roles = client.beta.organization.connectors.rbac_roles.list(connector_id)
```

Here `client` is Marcus's SDK client. `list` is the only method on this beta sub-resource.